**The Two Halves of a Plugin Settings File**

The plugin-dev toolkit, published in Anthropic's claude-plugins-official repository on GitHub, has a skill called plugin-settings. One of its reference documents, `parsing-techniques.md`, explains how bash scripts read `.claude/plugin-name.local.md` files. Such a file is markdown with two parts. At the top, between two `---` lines, sits YAML frontmatter, a block of fields that hold strings, numbers, booleans or lists. Below it is a markdown body that a script can extract on its own for prompts, documentation or additional context.

Each half has its own command. The frontmatter comes out with sed:

```bash
FILE=".claude/my-plugin.local.md"
FRONTMATTER=$(sed -n '/^---$/,/^---$/{ /^---$/d; p; }' "$FILE")
```

The `-n` flag turns off automatic printing. The address `/^---$/,/^---$/` covers the range from the first marker to the second, and the block `{ /^---$/d; p; }` deletes the marker lines while printing everything else.

The body comes out with awk:

```bash
BODY=$(awk '/^---$/{i++; next} i>=2' "$FILE")
```

Whenever a line is `---`, awk adds one to the counter `i` and skips that line. The condition `i>=2` prints the lines after the second marker. According to the guide, the command still works if `---` turns up in the markdown body.

With the frontmatter in a variable, a single string field takes two more steps, in which grep picks the line and sed removes the key. A further sed stage strips surrounding double quotes from a quoted value:

```bash
# Simple value
VALUE=$(echo "$FRONTMATTER" | grep '^field_name:' | sed 's/field_name: *//')

# Quoted value (removes surrounding quotes)
VALUE=$(echo "$FRONTMATTER" | grep '^field_name:' | sed 's/field_name: *//' | sed 's/^"\(.*\)"$/\1/')
```